**Which identifier goes in the path of List Bundle Domains**

Amara is scripting a report on what hosts a Claude Tag Bundle may contact. Her notes contain two identifiers, `apr_01SvpyRQK3nN6eH9uhRA7n1q` and `capp_011CZkZjLP1cWxj5EtMmdgbq`, and she has forgotten which one belongs in the URL.

The beta Claude API endpoint she is calling, List Bundle Domains, takes a single path parameter named `bundle_id`. It is a string that holds the Bundle's identifier, and a Bundle identifier starts with `capp_`. The second value in her notes is therefore the right one:

```
GET /v1/organizations/claude_tag/bundles/capp_011CZkZjLP1cWxj5EtMmdgbq/domains
```

The `apr_` value has the shape of the `id` on an individual Bundle Domain entry in the documented sample response, so it identifies one entry rather than the Bundle. Amara adds a check to her script that the value starts with `capp_` before it builds the URL.